**I read that an IRC dashboard made with Claude picked up a pneumonia surge linked to seasonal winds. Is that right?**

Yes. The International Rescue Committee's team in Burkina Faso caught a spike in respiratory infections in February 2026, with more than 25,000 pneumonia cases in a single month. According to Anthropic's customer story on the IRC, the team spotted it through multi-month trend analysis in the offline health dashboard built with Claude Enterprise. The team then traced the spike to harmattan winds, which were unusually warm and dusty and arrived ahead of the usual seasonal peaks.